A bakery owner is looking at an edited photo meant to anchor the second part of his ad and has to decide what happens next. At Gate 2 of the QuickDesign skill (anthropics/claude-plugins-community), after Claude generates and shows a banana edit (a Nano Banana reference image), the skill's picker looks like this:

```
question: "Use this banana edit as the Seg 2 reference?"
header:   "Approve"
options:
  1. label: "Looks good — proceed (Recommended)"
     description: "Run Seedance R2V with this edit. ~480cr."
  2. label: "Regenerate with tweaks"
     description: "Tell me what to change in the prompt and I'll re-edit. ~12cr per retry."
  3. label: "Cancel this segment"
     description: "Skip the edit and reuse the original source reference instead. 0 extra cost."
```

He can launch the video render for about 480 credits, pay about 12 credits for each retry of the edit, or drop the edit and go back to his original image at no extra cost.